A Slack channel member who wants to change the standing guidance Claude follows in that channel doesn't need admin settings. Unless the **Channel member edits** setting blocks members, they can follow the link in the footer of any Claude reply in the channel and edit the channel's custom instructions. Admins see that edit in admin settings, and members see admin edits too, because only one text exists behind both entry points. Claude Tag calls the member-facing entry point the **Configure** page.